**Design note: how control is divided in Claude for Education**

Claude for Education accounts are associated with a university's partnership with Anthropic. Some decisions belong to the university, while others need a request to Anthropic.

**University decisions.** The university's organization determines the Claude services and features that users can reach in their Claude for Education accounts, and it may restrict some functionality. Its designated Primary Owner is the role that manages those accounts and all associated data.

**Decisions that pass through Anthropic support.** Primary Owner Data Exports, Audit Log, and Thumbs Feedback are disabled by default. Anthropic acknowledges that a university may have a legitimate need to access data, and in that situation the Primary Owner has to contact Anthropic support to request and enable access.

**Anthropic's two data roles.** Which Anthropic documents apply depends on the capacity in which Anthropic acts:

- As a data controller providing the Claude services to the university, Anthropic describes in its Privacy Policy how it collects, uses and shares personal information.
- As the data processor for the Claude for Education plan, Anthropic's Consumer Terms of Service and Privacy Policy do not apply to that use.

**Consequence for rollout.** A university can limit features for its users by its own choice, but it should not assume that exports or the Audit Log are available until its Primary Owner has had them enabled through Anthropic support.